Greta handles IT for a logistics firm whose meeting app must connect an older conference-room system, reach drivers by telephone, let a colleague operate shared content from afar, and adjust the toolbar. In the Zoom Windows Meeting SDK, each of these is a Windows-only feature with its own getter on `IMeetingService`, according to the Zoom plugin's singleton-hierarchy guide.

H.323/SIP room system integration is reached with `GetH323Helper()`. Phone dial-in and dial-out use `GetMeetingPhoneHelper()`. Remote control of shared content comes from `GetMeetingRemoteController()`. UI control, which covers the SDK's UI window and toolbar customization, comes from `GetUIController()`.

Two of these getters, `GetH323Helper()` and `GetUIController()`, have no `Meeting` in their names. If the firm's code also targets other platforms, all four calls should sit within `#if defined(WIN32)` guards.